**Reading a `400` when you create a placeholder secret**

When a self-hosted Claude Managed Agents server refuses a new environment variable credential with status `400`, look at the field that the error names. The server enforces rules of its own, and two of them are worth checking first. The network type has to be `limited`, with no host outside the server's `egress.allowed_hostnames` list, which concerns `networking` and `allowed_hosts`. Header injection has to be declared explicitly as `{"header": true}` in JSON, which concerns `injection_location`, a field that can't be omitted.